On the Enterprise plan, the footer of Claude Tag's first reply in a Slack session may name a model other than the one in the scope's **Model** setting. That happens when the configured model is disabled: Claude picks a fallback that remains enabled, and it refuses only if all fallbacks are disabled as well. A disabled model also vanishes from the Slack model lists and can't be switched to on request. The cause is an organization-wide switch-off on the **Models** page.